Padding and margin between sections are a frequent place for generated CSS classes to cancel each other out. The risk is notable when a selector like `.section` meets a selector like `.cta`, so the specificity of CSS selectors, which determines whose styles win a conflict, needs careful structuring while the code is written. This caution and the two example selectors come from the frontend-design skill in the GitHub repository anthropics/claude-plugins-official.